A law office manager on a Claude Team plan wants a paralegal to have a modest monthly allowance beyond his seat's included usage, while a senior associate should have no personal cap.

Individual spend limits for usage credits handle both cases on Team and seat-based Enterprise plans. As an Owner or Primary Owner, she finds Spend limits by user, clicks "..." beside the paralegal's name, chooses "Edit limit," enters the amount, and clicks "Set limit." For the associate she opens the same window and selects "Set to unlimited."

Removing a personal cap does not free the associate from every restriction. Any organization-wide spend limit still applies to her, and on seat-based Enterprise plans, so does any limit set for her seat tier.